**Who pays when a Grid channel includes a workspace with no Claude organization**

Work that Claude does in a channel shared between your paired Slack workspace and a Grid workspace with no Claude organization bills to your organization, and your **Slack** page supplies its access and settings. Replies are possible only if the app was installed across the whole Slack organization and the enable switch heading the **Slack** page's **General** tab is turned on. Claude Tag calls this Enterprise Grid arrangement a channel shared with an unpaired workspace.